**What is Claude meant to do when a Common Room prospecting query returns far too many companies, or barely any?**

The prospect skill in the Common Room plugin sets two thresholds. With 50 or more results, Claude is told to summarize them and suggest a filter to narrow by. With fewer than 5, Claude is to name the criterion to relax.

Follow-ups are handled as edits. The skill tells Claude to apply each one as a change to the current filter and not as a new search. If a first query covers industry and company size and you then add a region, the region is added to the existing filter, and the industry and size criteria stay in place.